Three Claude API features share a requirement in C#: the advisor tool, task budgets and context editing are in beta, so the non-beta `client.Messages.*` path is not the one to call. With the Anthropic C# SDK, they go through `client.Beta.Messages.*`. Their type names carry a `Beta` prefix. A task budget is a `BetaTokenTaskBudget` stored in `BetaOutputConfig.TaskBudget`, and the advisor tool is declared with `BetaAdvisorTool20260301`.

```csharp
using Anthropic.Models.Beta.Messages;

var outputConfig = new BetaOutputConfig { TaskBudget = new BetaTokenTaskBudget { ... } };
```